The network hiccups just as a laundromat chain finishes approving payment in a customer-reply drafting tool, and the server's final call times out. The developer wonders whether to send the owner through approval again or simply retry.

For the Linked billing code exchange (beta, Claude Platform OAuth), where a back end trades the approval code for a connection and tokens, recovery depends on how it failed. After a timeout, send the same code once more.

An `invalid_grant` response is different. It means the redirect URI or the PKCE code verifier (the secret stored when the approval began) was wrong, or the code expired or was already used. Codes expire after 5 minutes. A wrong redirect URI or verifier uses up the code, so correcting the value and resending won't help: the customer has to approve again.